Claude drafts replies for Grace, an executive assistant, but she copies each one into Outlook herself and types meeting invitations by hand. She wonders whether Claude could do those steps.

Claude's Microsoft 365 connector is read-only until a Microsoft Entra admin grants write scopes, and write tools must also be enabled for the organization. With write tools on, Claude can send email, manage drafts and calendar events, update mailbox settings, and create and update files in OneDrive and SharePoint. In Microsoft Teams it can post or reply in a channel, send a chat message, or start a new chat on her behalf. Everything stays within Grace's existing Microsoft 365 permissions.

One limit remains: Claude can't change Teams settings or permissions, only send messages. If write tools don't appear after setup, Grace should disconnect and reconnect Microsoft 365 in Customize > Connectors.